**Continuing work after a Claude Tag conversation gets too long**

To keep working with Claude Tag in Slack once a conversation has outgrown its session, open a new thread and, if you like, paste in a summary of where the old one stopped. Users in a DM are pointed to a button: their version of the notice closes with "Click *New Chat* in the top right to start a fresh session". In threads and DMs alike, this fresh start is the answer to the notice that begins "This conversation is too long for me to process".